`/sandbox` is a Claude Code command that opens the sandbox panel. In that panel you pick a mode for the sandboxed Bash tool, the built-in feature that restricts the filesystem and network access of Bash, PowerShell, and Monitor tool commands.

```text
/sandbox
```

The feature it configures does not support native Windows, where WSL2, a container, or a VM is needed instead.